Searching Claude's reply for anything ending in ".png" is how a running club's race-report tool tries to find the pace chart it asked for. It gets a filename and no way to fetch the picture.

The handle it needs is a file ID, and that lives in a structured block. The code execution tool lets Claude run commands in a sandboxed container, and when Claude saves files to its output directory there, each file's ID appears in the tool result. Files written elsewhere stay in the container and aren't returned. This Python function collects the IDs from a Messages API response:

```python
def extract_file_ids(response) -> list[str]:
    file_ids: list[str] = []
    for item in response.content:
        if item.type == "bash_code_execution_tool_result":
            content_item = item.content
            if content_item.type == "bash_code_execution_result":
                for output_block in content_item.content:
                    file_ids.append(output_block.file_id)
    return file_ids
```

It checks the outer block type, then the inner result type, and reads `file_id` from each entry. Those IDs work with the Files API for downloading.